Which Slack change keeps Claude Tag session transcripts and which destroys them? Uninstalling the Slack app from a workspace is destructive, as is disconnecting a Slack Enterprise Grid. In both cases a Claude Enterprise organization loses the ability to fetch those transcripts through the Compliance API. The action among these three that leaves them intact is removal of the organization-wide installation from an Enterprise Grid.